An IT administrator for a building services firm keeps a list of the outside addresses that each of the company's tools talks to. The heating staff have started asking Claude about their UpHome apartments and controllers, and she needs to know which address to write down.

The answer is `ai.up.homes`. The staff are using UpHome Control, a plugin for Claude that answers questions about the buildings, apartments and controllers managed in UpHome Admin. The plugin includes a connector, the component that links Claude to the UpHome service, listed as "Uphome Control", and its marketplace entry reads "Connects to ai.up.homes". She records that address next to the plugin's name, along with two other details from the listing: it is read-only, and it is for UpHome customers in the European Union.